**Q: Quick check: events in the Zoom Video SDK Flutter wrapper come through a listener plus a set of event-type constants, correct?**

Yes. According to the video-sdk skill of the partner-built Zoom plugin, in Anthropic's knowledge-work-plugins repository, the Flutter wrapper's event channel works through `ZoomVideoSdkEventListener` and `EventType` constants. The event channel is one of the wrapper's four layers, alongside the core platform wrapper, the session object with its state models, and the domain helpers. Events matter in the last two steps of the skill's usage pattern: after invoking an async method, the app processes the event callback and state transitions, and then updates its UI or store from the event payload. The skill also advises keeping the event-to-state mapping centralized.